**`/etc/modprobe.d/claude-runner.conf`**

`/etc/modprobe.d/claude-runner.conf` keeps the `smc` and `rxrpc` kernel modules from loading on a Linux VM that runs a Claude Code self-hosted runner. It accompanies the nftables egress rule that confines the runner to the self-hosted Agent Proxy, which is in public beta. The file has one `install <module> /bin/false` line per module, and this command writes it:

```bash
printf 'install smc /bin/false\ninstall rxrpc /bin/false\n' | sudo tee /etc/modprobe.d/claude-runner.conf
```

Include the setting in the VM image, or reboot before starting the runner.